Claude Cowork, Anthropic's product for giving Claude a goal to complete across chosen files and tools, runs on three surfaces: web, desktop and mobile. Anthropic describes it as the same Claude wherever the user works. In practice, a task begun at a desk can be picked up later on a phone.